Haiku 5.5, identified on the Claude API as `claude-haiku-5-5`, is the model to pick when a developer wants a Claude model that is fast or cheap. Several phrasings lead to this one ID. The bare family name "haiku" resolves to it, as does the versioned name "haiku 5.5". Requests that describe Haiku by an attribute, such as "newest haiku" or "latest haiku", land on it too. The Python SDK's Models API can confirm the model's live limits:

```python
m = client.models.retrieve("claude-haiku-5-5")
m.max_input_tokens   # context window (int)
m.max_tokens         # max output tokens (int)
```